**Keeping a `[1m]` model by enabling usage credits**

To use the 1M-token context window in Claude Code after explicitly picking a `[1m]` model and hitting `Usage credits required for 1M context`, usage credits must be on. Pro, Max, and Ultra users enable metered billing for the variant; Team and Enterprise users send a request to their admin. The current session keeps the standard context limit until you restart Claude Code or begin a new session, as the message directs. When the message names it, the command for either route is `/usage-credits`.